**I was about to paste my MCP server's internal address into the Create session form. A coworker says tunneled servers use a different URL. Which one?**

Your coworker is right. With MCP tunnels on Claude Platform (research preview), the URL is a subdomain of the tunnel's assigned **Domain**, which looks like `abcd1234.tunnel.anthropic.com`, followed by a path. The Claude Console's **Create session** dialog box asks for two parts:

- **Subdomain:** the subdomain that your proxy's `routes` map sends to that MCP server, such as `wiki`.
- **Path:** the path that the MCP server expects, such as `mcp`.

Then read the **Resolves to** line and check that both parts appear under the tunnel domain. With the example values it shows:

```
https://wiki.abcd1234.tunnel.anthropic.com/mcp
```